**Q: We want a morning briefing to run on a schedule with Anthropic's knowledge-work-plugins sales plugin. What permission settings should we use?**

Set the send, post and write tools to **ask**. That is the advice the plugin's README gives admins for scheduled runs, such as a morning briefing or a weekly deal signals digest.

Each connector can allow, ask or block each of its tools. With those three kinds of tool on ask, nothing goes out and nothing changes without a person approving it. An email or a CRM update from a scheduled run would therefore wait for someone's approval.